# Anatomy of a cURL request to Claude Opus 5.5 on Amazon Bedrock

The request below goes to Amazon Bedrock's `bedrock-runtime` endpoint, and cURL signs it with AWS credentials held in environment variables.

```bash
eval "$(aws configure export-credentials --format env)"

curl https://bedrock-runtime.us-west-2.amazonaws.com/model/global.anthropic.claude-opus-5-5/invoke \
  --aws-sigv4 "aws:amz:us-west-2:bedrock" \
  -u "$AWS_ACCESS_KEY_ID:$AWS_SECRET_ACCESS_KEY" \
  -H "x-amz-security-token: $AWS_SESSION_TOKEN" \
  -H "content-type: application/json" \
  -d '{
    "anthropic_version": "bedrock-2023-05-31",
    "max_tokens": 1024,
    "messages": [{"role": "user", "content": "Hello, world"}]
  }'
```

**What must already be true.** The developer has requested access to Anthropic models on Bedrock's Model Access page in the AWS Console. Because Anthropic model availability varies by region, the region in the URL deserves a check against AWS's documentation on model availability by region, which carries the latest information.

**The model segment.** `global.anthropic.claude-opus-5-5` is an inference profile ID. It has three parts: the prefix `global`, a period, and the base model ID `anthropic.claude-opus-5-5`.

**What the prefix does.** It decides where AWS routes the request through cross-region inference (CRIS). The prefixes are `global`, `us`, `eu`, `jp` and `au`. Each model accepts its own subset, and Claude Opus 5.5 accepts all five. AWS adds prefixes during a model's life, so AWS's Anthropic model cards can differ from the table that Anthropic publishes.

**What happens without it.** In most AWS regions, a request that carries only the base model ID fails with HTTP 400. The message says that invoking that model ID with on-demand throughput isn't supported, and it advises a retry with "the ID or ARN of an inference profile that contains this model."

**The other accepted name.** As that message indicates, Bedrock also takes the profile's full ARN in place of the short ID. Its form is `arn:aws:bedrock:{region}:{account-id}:inference-profile/{inference-profile-id}`.